**Q: If I share a Claude smart report with our finance director and she forwards the link to her whole team, can they all open it?**

Not unless they already have access. On Claude Enterprise, smart reports are shared with individual users in your organization: click "Share," then add the people you want. A shared report opens only through the sharing link, and that link works only for the people the report is shared with and for admins who can already view reports.

A teammate who gets the forwarded link but is neither on the share list nor such an admin can't open the report. To give someone on her team access, click "Share" and add that person.